Subtopics a student got wrong in earlier bar practice come back more often in later sessions, because past misses are read from the `session_history` record and used as weights. Feedback arrives question by question: the student sees a single item, answers, and then gets the right choice along with the reason every other choice fails, including any jurisdiction-specific treatment. Claude follows this sequence under the bar-prep-questions skill, which Anthropic's claude-for-legal repository includes in its law-student plugin.